A subtitle-translation service closes a customer's account at noon while an agent is halfway through that customer's long job. The developer wants to block new work for the account without terminating the job in progress.

In Claude Managed Agents (beta, header `managed-agents-2026-04-01`), the customer's third-party credentials live in a vault, which sessions reference through `vault_ids` at creation. Archiving the vault draws the line he wants:

```
POST /v1/vaults/{id}/archive
```

Sessions that are already running continue. Any future session that references the archived vault fails, so his scheduler should stop passing that vault's ID.

The running job keeps going, but its access does not last. Archiving purges the vault's secrets, and credentials are re-resolved periodically during a session, so the archival takes effect in the running session without a restart.